`messages[0]` is off limits for a `role: "system"` entry in a Claude API request. On models that support mid-conversation system messages, such an entry has exactly two valid predecessors: a user message, or an `assistant` message that ends in server-tool use. Its successor is restricted as well. Either the system entry closes the array, or an `assistant` turn comes right after it. A user message placed immediately after the system entry breaks the rule, because it is neither of those two options.